`sandbox_egress_restricted` is an error code that Remove Plugin Installation Setting (`DELETE /v1/organizations/plugins/{plugin_id}/installation_settings/{target}`) can return in the Plugins API for Claude Enterprise organizations. It comes with HTTP status 403. The code appears in the response body as the value of `error.details.error_code`. Besides this code, the endpoint can return the general HTTP errors that any method of the API can return.